Kenji, a market researcher, uses several outside services through Claude. A teammate raises the risk of prompt injection, and Kenji waves it off, saying Claude already defends against that, so there is nothing left for him to think about.

He is half right. Claude does have built-in protections, but users of third-party connectors, those built by someone other than Anthropic, should still stay aware of prompt injection risks. This applies whatever label the connector has, whether Verified, Community or Custom. Anthropic doesn't run a third-party connector's servers, and the developer can change its tools at any time. For Kenji, awareness sits alongside the other standard precautions: connecting only to developers and organizations he trusts, reviewing permission scopes carefully during authentication, and watching for unexpected changes in how tools behave.